**Archived the wrong environment. What's the undo endpoint?**

I sent `POST /v1/environments/{id}/archive` with our main Claude Managed Agents environment's ID by mistake. I expected an unarchive route next to it.

**Answer:** There isn't one. For a Managed Agents environment, the reusable configuration template that session containers are built from, archived is a terminal state, and the API has no unarchive operation. The environment is now read-only. Sessions that were already using it continue, but new sessions cannot reference it. To start sessions again, create a replacement with `POST /v1/environments` and pass the replacement's ID as `environment_id` when you create them. Because the call is irreversible, have any script that archives environments confirm the ID before sending the request.